An operations engineer runs many sandboxed jobs on one host. One of them requests a huge response and then stops reading, and he needs to know how much memory the proxy will hold for it.

With `tlsTerminate`, where Anthropic Sandbox Runtime (srt) decrypts tunnels in its own process, responses to a client that is not reading are bounded. The response waits once about 1 MiB is queued for that client, or once all tunnels together have 256 MiB queued. This holds on Node and Bun alike. The limits concern responses going to the client; request bodies going to an upstream that has stopped reading behave differently under Bun, where they are buffered in the SRT process without bound.